To confirm that requests are flowing through a self-hosted Agent Proxy in Claude Code, read its log, which consists of JSON lines. You'll find it on standard error, or in whichever file `SELF_HOSTED_AGENT_PROXY_LOG_FILE` points to. Relayed GitHub traffic and WebSocket connections to the Anthropic API are left out of this check. Every other request that the proxy has read and completely forwarded shows up as an `agent_proxy_forward_complete` line.